A supervising partner signs off on everything her team sends out, and she wants to know whether an automated legal process lets a lawyer correct it midway. Harvey's Workflows product, in which customers can select Claude models, uses a human-in-the-loop approach: a person reviews the work at stages along the way. Niko Grupen, Harvey's Head of Applied AI, described it in Anthropic's case study on Harvey: "At every checkpoint you can step in—add, edit, delete, or reshape content—before giving it your stamp of approval." He added, "The Harvey system then comes up with the final work product from there." The order is specific. A Harvey agent surfaces intermediate work, the user changes it as needed and approves it, and the system then produces the final work product.